**Worked example: a two-turn summary with Claude on Amazon Bedrock, with and without prompt caching**

An application asks Claude to summarize a long text, and the user then asks for a revision.

*Request 1* contains one user message: "Summarize this long text:" followed by the text. Claude returns a summary.

*Request 2* continues the conversation, so it contains three things: the same original message, Claude's summary, and a new message that begins "The summary needs more focus on".

**Without prompt caching.** Claude processed the long first message moments ago, but it discarded that work after replying. When the message arrives again in request 2, Claude has to repeat the same preprocessing from the beginning. Prompt caching was built to remove this inefficiency.

**With prompt caching.** Prompt caching saves the preprocessing instead of discarding it.

- During request 1, the initial request, Claude writes to the cache. The cache behaves like a lookup table: the entry pairs the "Summarize this long text:" message with the computational results of processing it.
- During request 2, Claude checks the cache, finds the content it has already processed, and reads the stored work instead of starting from scratch.

**Result.** Request 2 uses cached content, so it is both cheaper and faster to execute than it would have been otherwise. Request 1 has nothing to read yet; its role is to put the work into the cache for the requests that follow.